**Confirming that reuse is really happening**

Yuki added one line to her translation-review tool so that its long style guide would stop being billed in full on every Claude API call. The responses look the same as before, and she would like proof without waiting for the invoice.

For prompt caching, the evidence is the cache-read token count in the response's usage. With the Python SDK, she sends two calls with the same prefix and inspects each response `r`:

```python
print(r.usage)
```

Cache reads stay at zero when caching is off or when the prefix is unstable. When the cache hits, later calls read back the whole prefix. In the Claude Cookbook's cost optimization demo (August 9, 2026), call 1 wrote 13,097 tokens and read 0, and call 2 read 13,097. A zero on Yuki's first call is expected. A zero on the second points to dynamic content in the system prompt or a tool description.